**Four security practices for Claude Code plugins**

Credentials, server connections, hook input and privileges each get one recommended practice when building a Claude Code plugin. Environment variables hold the credentials, HTTPS/WSS is used for Model Context Protocol (MCP) servers, input validation is applied in hooks, and the principle of least privilege governs access. The README of Anthropic's plugin-dev plugin groups these four under the heading "Security First" and says that all of the toolkit's skills emphasize them.